# Decision guide: vertical or horizontal bars in createBarChart

The `/build-dashboard` skill, in the data plugin of Anthropic's knowledge-work-plugins repository, draws Chart.js bar charts with `createBarChart(canvasId, labels, data, options = {})`. One line decides the orientation:

```javascript
const isHorizontal = options.horizontal || labels.length > 8;
```

The result feeds `indexAxis: isHorizontal ? 'y' : 'x'`.

**Eight categories or fewer, with no preference:** pass nothing, and the bars stand vertically with `indexAxis` set to `'x'`.

**Eight or fewer, with sideways bars wanted:** set `options.horizontal`.

**Nine or more:** the chart turns horizontal by itself. Setting `horizontal` to false does not prevent this, because the label count alone satisfies the condition.

The value axis, meaning the axis that measures bar length, follows the orientation. It is x for horizontal bars and y for vertical ones. Only that axis shows grid lines and has its ticks formatted by the skill's `formatValue` helper. The tooltip reads the bar's value from `context.parsed[isHorizontal ? 'x' : 'y']`.

Three further choices do not depend on orientation:

- **Dataset name:** `options.label` defaults to `'Value'`.
- **Colors:** `options.colors` is used for both fill and border. Without it, the fill is each entry of the `COLORS` array plus `'CC'`, and the border is `COLORS`.
- **Number format:** `options.format` defaults to `'number'`.

```javascript
createBarChart('revenue-chart', labels, data, { horizontal: true, label: 'Total Revenue', format: 'currency' });
```

In every case the function draws a single dataset with the legend hidden, `borderWidth: 1` and `borderRadius: 4`.